The `content` field of a `compaction` block tells a client whether beta threshold compaction produced a summary on a Claude message thread. Below the trigger of the `compact_20260112` edit, the thread works as usual. At the trigger, the API writes the summary and stops with `stop_reason` `"compaction"`. If `content` is `null`, no summary exists, and the block must not seed a new thread. `stop_reason` can then be `"refusal"` when safeguards blocked the summary, so check each response for the block itself.